An engineer at a code-analysis vendor is picking the AWS account that will carry Claude requests whose data isn't stored. The busiest account looks convenient, but it already serves end customers (the vendor's own customers) with Enterprise Frontier Safeguards.

That account is the wrong choice. When setting up zero data retention (ZDR) for end customers on Amazon Bedrock, an account that already serves end customers with Enterprise Frontier Safeguards is passed over, and a different AWS account is used for ZDR.

A related caution applies later in setup, at the step where the account's retention mode is set to `none` so that Amazon Bedrock blocks models that would store requests or responses. If the account, or a project in it, was set up for Enterprise Frontier Safeguards, the engineer asks the Anthropic account team before changing its mode.